A biostatistician at a university is sent a draft outline and asked where the patient numbers, the mid-study looks at the data and the breakdowns by subgroup will appear. The outline comes from the clinical-trial-protocol skill for Claude Code in Anthropic's anthropics/healthcare repository.

Section 9, Statistical Considerations, of its fixed table of contents holds 9.1 Statistical Hypotheses, 9.2 Sample Size Determination, 9.3 Populations for Analyses and 9.4 Statistical Analyses. Subsection 9.4 has nine parts, in order: general approach, analysis of the primary efficacy endpoint(s), analysis of the secondary endpoint(s), safety analyses, baseline descriptive statistics, planned interim analyses, sub-group analyses, tabulation of individual participant data, and exploratory analyses. Patient numbers therefore go in 9.2, interim looks in 9.4.6 and subgroups in 9.4.7. The skill's README warns that generated protocols do not substitute for professional biostatistician review, so her check is still needed.